A developer on a real-estate listings product wants to see how the listing-writer assistant performs on another model, just once. Her workaround is to edit the shared assistant, run the test and edit it back, which leaves two extra entries in its history.

Claude Managed Agents offers `agent_with_overrides` for this. An agent is the versioned configuration, and a session is a single interaction with it. This form of the `agent` parameter replaces parts of the configuration for one session, such as trying a different model or granting an extra tool, without versioning the agent.

It takes `id`, an optional `version` (omitted means latest), and any of `model`, `system`, `tools`, `mcp_servers` and `skills`. In Python:

```python
session = client.beta.sessions.create(
    agent={
        "type": "agent_with_overrides",
        "id": agent.id,
        "model": "claude-opus-5-6",
    },
    environment_id=environment_id,
)
```

Other sessions are unaffected, because the agent resource isn't modified.